Claude Cowork adoption and depth metrics show whether people use the product and how deeply. Adoption is tracked with activation rate (logged in / licensed), weekly actives by cohort, return rate (week-2 retention), and days from training to first real task. Depth is tracked with sessions per active user, advanced-feature uptake (connectors, skills, plugins), champion-to-user touchpoints, and help-session participation. Champions are enthusiastic adopters who help drive adoption among their peers.